The "Web search" option in a Claude chat turns internet searching on or off. To enable it:

1. Click the "+" button in the lower left corner of the chat window.
2. Find "Web search" in the dropdown and click it.
3. Confirm that a checkmark appears beside it.

A second click disables the feature and removes the checkmark, and it can be re-enabled at any time. Team and Enterprise workspaces need an Owner or Primary Owner to enable web search first. The new Claude experience does not have this toggle.